**Q: I've been assuming that listing review cases in Claude's beta Compliance API only shows the ones still open, since those are what need attention. Is that how it works?**

No, closed cases come back too. The List Review Cases endpoint returns both open and closed cases unless `status` is set:

```
GET /v1/compliance/review/cases
```

If you leave `status` unset, expect a mix of the two in the results. Two other behaviors shape what you get. The list covers the review cases of every organization that your API key can reach, so a key with access to several organizations gets cases from all of them. The default ordering puts the newest cases first.